Starting from an empty folder, a Ruby developer wants an agent that drafts release notes for his team's repositories, with Anthropic hosting the tool execution. He has never built one and doesn't know which pieces come first.

Claude Managed Agents (beta) is the Anthropic-hosted surface for server-managed stateful agents with per-session sandboxes. The `claude-api` skill, which ships with Claude Code, scaffolds a new one:

```text
/claude-api managed-agents-onboard
```

The subcommand runs as an interview. It explains the mental model of Agent configs versus Sessions, templates an agent config, and configures environments and tools. It then sets up the session loop and produces runnable code in the project's language, here Ruby. It also covers the mandatory flow of creating the agent once and starting a session for every run.